The founder of a growing startup likes a generous new benefits page, but his counsel worries it commits the company to more than it plans to give. The final step of the `policy-drafting` skill, in the employment-legal plugin of Anthropic's claude-for-legal repository, is a cross-check built around three questions. Does the policy conflict with anything already in the handbook? Does it promise more than the company intends to deliver? Does it inadvertently create a contract? The skill explains why these matter: a policy is a promise, courts hold employers to handbook promises, and some states treat handbook policies as contractual. For that last reason it calls for including the standard "this is not a contract" language if the handbook doesn't already have it.